Yuki is a site reliability engineer whose company runs Claude Code through Amazon Bedrock in one division and Google Cloud's Agent Platform in another. She already maintains the company's monitoring dashboards and wants one view showing who consumes how many tokens and which tools get used, whichever cloud a developer is on.

OpenTelemetry export fits. Claude Code metrics can be exported with OpenTelemetry from each developer's machine to the company's own observability stack. That yields per-user token counts, costs, and tool activity regardless of provider, so both divisions land in the same place. It also fills a gap, since Anthropic's analytics dashboards don't cover usage on these clouds.

The cost figures are estimates, computed at list price by default. If the company pays contracted rates, the `modelPricing` managed setting (Claude Code v2.1.242 or later) changes the rates that Claude Code reports.